One log line keeps repeating on a new server at a furniture marketplace: `relay authenticated`. The developer, who is linking Claude to seller listings, reads it as good news, but the connection never comes up.

In a Claude Enterprise MCP tunnel, that pattern can mean the tunnel is at capacity. A tunnel client that is refused at the limit waits and repeats `relay authenticated`. The `doctor` command passes in this state, so it doesn't settle the question.

To confirm, the developer reads the tunnel client's log without `--since` and looks for:

```text
relay reports this tunnel at capacity
```

That line appears only in about the first minute of the wait, so a log limited to recent entries can miss it. On Helm, an older such line from a pod that shows `2/2` under `READY` needs no action. Research preview tunnels follow these instructions only on release 3.0.0 or later.